**Original schema and sent schema: one field compared**

The original schema in a Claude structured outputs request is the JSON schema that the developer writes, and the sent schema is the simplified version that most SDK helpers produce from it. Take this field:

```json
{ "type": "integer", "minimum": 100 }
```

After transformation, Claude sees a plain integer, and `{minimum: 100}` has been added to the field's description. The original still matters when the helper validates responses: the reply is then checked against `minimum: 100` in the developer's own code. The Java SDK performs no such transformation.